**Decision guide: placing an organization on the modernization maturity model**

The example maturity model in "Getting started with code modernization," Chapter 07 of Anthropic's code modernization playbook, rises through four levels: Ad hoc first, then Planned, then Systematic, and finally Optimized. The questions below match observable signs to the level that the playbook associates with them.

**Does knowledge of the legacy system exist only in the heads of retiring experts?** That is an Ad hoc trait. Other signs are a complete lack of documentation, test suites and transition plans, along with technical debt that compounds because teams add workarounds rather than touch core legacy code.

**Is there a basic inventory of legacy systems, but little more?** An inventory that records lines of code, age and criticality, with no sophisticated ROI (return on investment) analysis, points to Planned. At this level some automated conversion tools help, yet humans still verify most translations manually.

**Is every subroutine documented and every dependency mapped?** Those are marks of Systematic. An organization at this level also has established playbooks for common patterns, such as batch-to-streaming and monolith decomposition, and its automated testing ensures compatibility.

**Does modernization carry on continuously in the background?** Ongoing removal of dead code, query optimization and refactoring to modern frameworks describe Optimized. Two further signs belong to this top level: AI automatically generates compliance updates when regulations change, and humans concentrate on strategy while AI handles routine transformations.